# Claude Tag Bundles and their Plugin lists

In the Claude API's beta organization endpoints for Claude Tag, a Bundle holds a list of Plugins, and those Plugins load in the sessions that can use the Bundle. Changing what a Bundle holds therefore changes what loads in those sessions.

The method that makes this change is Update Bundle Plugins:

```
POST /v1/organizations/claude_tag/bundles/{bundle_id}/plugins
```

The path names one Bundle. Its `bundle_id` is a string that starts with `capp_`, for example `capp_011CZkZjLP1cWxj5EtMmdgbq`.

The request body has one parameter, `plugin_ids`, an optional array of strings that also accepts null. The method works by replacement, so the effect depends on which of these forms the body takes:

| What the body contains | Effect on the Bundle |
|---|---|
| An array of entries | The array replaces the whole list |
| An empty array | The list is cleared |
| `null` | The list is cleared |
| No `plugin_ids` field | Nothing changes |

The last two rows have opposite results. Sending `"plugin_ids": null` empties the Bundle, while leaving the field out keeps every Plugin in place.

A successful call returns a `BetaClaudeTagBundlePlugins` object, which describes the Plugins the Bundle holds:

```json
{
  "bundle_id": "capp_011CZkZjLP1cWxj5EtMmdgbq",
  "plugin_ids": [
    "plugin_01JyHfbRkZvD1gW7oTqXc3Ne"
  ],
  "type": "bundle_plugins"
}
```

This response shows a Bundle with a single Plugin, and its `type` field reads `bundle_plugins`.